**Java shop here. The Claude SDK has a tool runner, so Managed Agents custom tools are covered too, right?**

Not in Java. Two helpers have similar names. The regular tool runner, which handles the agentic loop for Messages API requests, is available in the Python, TypeScript, C#, Go, Java, PHP and Ruby SDKs. The session tool runner, which runs your tools when a Managed Agents session makes custom tool calls, comes in three SDKs: Python, TypeScript and Go. To use that helper, write the component that executes your custom tools in one of those three languages. The session runs the agent loop itself. Tool runner support for Managed Agents is in beta, for all models, on the Claude API and Claude Platform on AWS.